For a geography tutoring app, Amara has been gluing every earlier question onto each new prompt so that a student's follow-up, such as "that city", makes sense to Claude.

She can drop the workaround by using `ClaudeSDKClient` from the Python Agent SDK, which reuses one session across several exchanges. She calls `await client.query(...)` repeatedly inside the same `async with` block and gives every call its own `receive_response()` loop. The session retains the previous context, so the second question below is understood as referring to the city from the first:

```python
import asyncio
from claude_agent_sdk import ClaudeSDKClient


async def main():
    async with ClaudeSDKClient() as client:
        await client.query("What's the capital of France?")
        async for message in client.receive_response():
            print(message)

        await client.query("What's the population of that city?")
        async for message in client.receive_response():
            print(message)


asyncio.run(main())
```

The standalone `query()` function differs: it starts a new conversation on each call unless `continue_conversation=True` or `resume` is passed.